**Can the first of two neighboring thinking blocks be cut alone?**

It can't. Picture an assistant turn that opens with two thinking blocks in a row and then a `tool_use` block. Even if the first of the two is the oldest thinking in the conversation, it can't be left out while the second is sent. On Claude API models with preserved thinking, thinking blocks in a turn that have nothing else between them are checked together, so both go or both stay.